**Avoiding silent retries on dispute queries**

Retrying a throttled PayPal query three times without feedback leaves the user watching a spinner for 30+ seconds before an error. The better course is to drop PayPal at the first rate-limit error, note `PayPal: rate-limited — not included` under Sources in the report, carry on with the other connectors, and suggest a narrower date window for another try. This handling is prescribed for Claude by the review-reputation skill in Anthropic's Small Business plugin, whose gotchas file reports aggressive throttling by PayPal's disputes API when a date window contains many disputes.